In Foundry, a dental-supply distributor's cloud team created a Claude deployment and called it `support-bot-main`. The support agents refer to the model by its model ID, and the developer doesn't want to paste a deployment name into each agent's definition.

A self-hosted Claude Managed Agents server can translate between the two with `inference.model_id_overrides`, a map from a model ID to the exact ID that the provider expects. With the `foundry` provider, that exact ID is a deployment name:

```yaml
inference:
  provider: foundry
  model_id_overrides:
    <model-id>: support-bot-main
```

The map works with `bedrock`, `vertex`, and `foundry` only, and has no default. It has no environment variable, so it goes in the settings file: `compose.config.yaml` on Docker Compose, or the `server.config` value of the server Helm chart on Kubernetes.